**Email as Claude's matching identifier with OneLogin**

Email is the primary identifier Claude uses to pair a single sign-on (SSO) login with a provisioned seat, and the two strings have to match exactly. In OneLogin, the Claude app has two independent configurations in separate tabs: SCIM provisioning, which sets up the seats, and SAML SSO, which handles login. Each one can pull from a different user profile field. When they send different values, the resulting email mismatch blocks access. This affects Claude Enterprise plans and Console organizations that use SCIM provisioning.